Progress output during a long Claude batch run comes from polling: fetch the batch, print how many requests remain in flight, pause for a while (60 seconds in this example), and fetch again. The loop exits when the status says processing has ended. In the Anthropic Go SDK for the Message Batches API, the count is `batch.RequestCounts.Processing`, the exit value is `anthropic.MessageBatchProcessingStatusEnded`, and the fetch is `client.Messages.Batches.Get`.

```go
for batch.ProcessingStatus != anthropic.MessageBatchProcessingStatusEnded {
    time.Sleep(60 * time.Second)
    batch, err = client.Messages.Batches.Get(ctx, batch.ID, anthropic.MessageBatchGetParams{})
    if err != nil {
        log.Fatal(err)
    }
    fmt.Println("still processing:", batch.RequestCounts.Processing)
}
```